Claude Tag, Anthropic's agent for team channels, handled a Firecrawl layout bug on September 15. Cofounder Eric Ciarla posted a screenshot in the #ai-engineers Slack channel showing divider lines spilling into Firecrawl's navigation and tagged @Claude. Claude traced the problem to four settings cards and had a pull request up 9 minutes 30 seconds later, with 127 unit tests passing. Ciarla reviewed and merged the fix less than 18 minutes after posting the screenshot, according to Anthropic's case study.